An Android specialist has been lent to a team whose music-lesson app is written in Flutter. His job is to prepare the Android side for video calls, and he needs to know how old a system version the app may target and what it must ask users to allow.

For a Zoom Video SDK integration, the answer comes from the Flutter setup guide in the Zoom plugin, a partner-built Claude plugin in Anthropic's knowledge-work-plugins GitHub repository. Its Android host app requirements cover both points.

He sets `minSdk`, the lowest Android API level the app supports, to at least `28` in the app module. He also adds runtime permissions, which the app requests while it is running, for the camera and the microphone. Bluetooth connect is a third permission, and the guide attaches a condition to it: it is added where applicable.